**Q: Working with Claude on Vertex AI, I keep seeing "tokens." That's just another name for words, isn't it?**

Not exactly. Tokenization is the first stage of Claude's processing once Google Cloud's Vertex AI receives your request: Claude breaks the input text into smaller chunks called tokens. A token can be a whole word, but it can also be part of a word, a space, or a symbol.

Thinking of each word as one token is a handy simplification. For example, "What is quantum computing?" can be pictured as five tokens: "What", "is", "quantum", "computing", and "?". Tokens are also the unit of your request's max tokens limit and of the input and output counts reported in the response's usage data.